A product designer at a coding-assistant company is sketching a settings screen with a button that takes a customer to the Verification Portal. She asks the backend developer where the button's link should come from.

Their platform registers each end customer as a user profile in the Claude API's beta User Profiles API, so the link comes from the Create Action URL endpoint:

```
POST /v1/user_profiles/{user_profile_id}/action_urls
```

This call creates a link that sends the profile's end customer to the Verification Portal. The path names one profile, so the backend fills in `{user_profile_id}` with the ID it received when registering that customer, makes the call, and puts the resulting link behind the button.

A separate endpoint, `POST /v1/user_profiles/{user_profile_id}/enrollment_url`, creates a link to the Verification Portal from Claude Platform on AWS.